Maren administers claude.ai for a logistics firm on Claude Enterprise. A shared plugin changed last week, and she has been asking its author to email her the files so she can see what a particular release contained. The copies she receives don't always match.

Anthropic's Plugins API removes the guesswork. Its Download Plugin Version Archive endpoint, `GET /v1/organizations/plugins/{plugin_id}/versions/{version}/content`, returns a single version's `.zip` archive exactly as stored. Maren supplies the plugin's ID and the version's ID in the path and gets the stored files.

If she fetches a plugin from a member's personal plugin marketplace, that download can be recorded on the Compliance API activity feed. The Plugins API serves Claude Enterprise organizations only, and not those with HIPAA readiness enabled or Claude Platform (Claude Console) organizations.